**JSON fragments leaking into the chat bubble**

*I append every delta from a Claude Messages API stream to one buffer. Users now see a sentence followed by `{"location":`. What am I mixing up?*

Two content blocks of the same message. A single streamed reply can include prose and a tool call, and the `index` on each block event says which block it belongs to. In an example from `claude-opus-5`, index 0 is text: `text_delta` events spell out "Okay, let's check the weather for San Francisco, CA:", and a `ping` event appears within that block. Index 1 is the `tool_use` block for `get_weather`, whose arguments arrive as `input_json_delta` events. Keep a buffer per index, display only the text, and allow for any number of `ping` events.